**One rule for creating and listing at both levels of secret storage**

A script that provisions secrets for Claude Managed Agents (beta) creates things and then lists them, first for vaults and then for the credentials a vault holds. The same rule serves both levels. To add an item, the script sends `POST` to the collection; to see the items, it sends `GET` to that same URL. Against `/v1/vaults`, the pair of calls is CreateVault and ListVaults. Against `/v1/vaults/{vault_id}/credentials`, which is scoped to a single vault, they become CreateCredential and ListCredentials.